**I thought the Go SDK could only upload files to Claude and nothing more. Is there any way to see what's stored or remove something?**

Uploading is just one of the operations. In the Anthropic Go SDK, the `client.Files` service for the Claude Files API has four more methods alongside `Upload`: `List`, `Delete`, `Download` and `GetMetadata`.

For your two needs, `client.Files.List` lists files and `client.Files.Delete` removes one. `client.Files.GetMetadata` fetches a file's metadata, and `client.Files.Download` is the download method. The Files API is out of beta, so you use `client.Files` with no beta header, provided that your Go SDK is version 1.65.0 or later.